**Q: What is `./output` relative to in Claude Code's sandbox settings?**

It depends on which file holds the entry. Paths in the `sandbox.filesystem` lists and in `credentials.files` resolve by their prefix:

| Prefix | Resolves to |
| :- | :- |
| `/` or `//` | Absolute, from the filesystem root |
| `~/` | Relative to the home directory |
| `./` or none | Project root for project settings, `~/.claude` for user settings |

In `.claude/settings.json`, `./output` therefore becomes `<project-root>/output`. Written in user settings, the same entry is relative to `~/.claude` instead. The other prefixes are simpler: `/tmp/build` stays `/tmp/build`, and `~/.kube` becomes `$HOME/.kube`.